Yusuf, a freelance mobile developer using a client's LLM gateway, runs `/context` in Claude Code to see how much room his session has left. The numbers look approximate, and he has started keeping a mental safety margin.

The client's gateway probably doesn't expose token counting. In Claude Code this feature has no beta header pairing and uses the `count_tokens` endpoint, which in the Anthropic Messages format is `/v1/messages/count_tokens`. The endpoint is optional. Without it there is no error: Claude Code falls back to a character-based estimate, so `/context` shows approximate counts.

On a Claude apps gateway, Anthropic's self-hosted gateway, Claude Code can instead send a billed request to get the count.

For exact token counts, Yusuf asks the gateway operator to expose the endpoint.